**`marketplace_id`: where to get it**

`marketplace_id` identifies a plugin marketplace in the Claude Enterprise Plugins API, and you need it to upload into that marketplace or to filter the plugin list by it. `GET /v1/organizations/plugin_marketplaces` supplies it, even for a marketplace that has no plugins so far. The library marketplace behaves differently: it shows up in the list only once something has been created in it for the first time, whether in claude.ai or through the API.